**Q: What should I see when the move to Claude Tag is finished?**

Check three things in the Claude Tag admin settings at `claude.ai/admin-settings/claude-tag`:

1. Your workspace is listed under **Connected workspaces** on the **Slack** page.
2. The **Slack** page's **Claude Tag version** is **New**.
3. No row on the **Channels** tab shows **legacy Claude in Slack**, the marker for a workspace or channel still set to the earlier Claude in Slack app.

The second and third checks are separate because the **Slack** row never displays that marker, and its version is on its **Advanced** tab. When all three hold, the migration from the earlier app is complete.